A controller closing the books needs a TRES Finance ledger link that covers exactly April 1 to April 30, 2026, and he is unsure which date setting belongs beside those two days.

The tres-ledger-link skill in the TRES Finance plugin for Claude Code gives the rule in its validation checklist. The start and end parameters, `fromDate` and `toDate`, are UTC dates in `YYYY-MM-DD` form. They must be paired with `dateType=Custom%20date`, or `dateType` must be omitted. They are never paired with `Last%2030%20days` or `All%20time`. With `All%20time`, the dashboard ignores both dates, so the skill leaves them out of such links.

His link reads:

```
https://<subdomain>.tres.finance/ledger?fromDate=2026-04-01&toDate=2026-04-30&dateType=Custom%20date
```

`Custom date` is the `dateType` value meant for an arbitrary range, and its space is encoded as `%20`.